**`echo "$server"` prints nothing**

*During a Kubernetes rollback of self-hosted Claude Managed Agents I ran this and got a blank line. Is my server gone?*

```bash
server=$(kubectl -n cma-server get deployment -l anthropic.com/role=server -o jsonpath='{.items[*].metadata.name}')
echo "$server"
```

Check first that `kubectl` points to the right cluster, which is the step to take when this output is empty.

The command looks in the `cma-server` namespace for the Deployment labeled `anthropic.com/role=server` and stores its name in `$server`. Components carry the `anthropic.com/role` label, with values that include `server`, `dispatcher` and `sandbox`. Get a real name before continuing, because later steps use it to scale `deployment/$server` to zero and to read the log of `job/$server-migrate`.